**Code review: parsing Claude Security activities from the Claude Compliance API (Python)**

A pull request adds this Python function, which summarizes activity dictionaries returned by GET `/v1/compliance/activities`:

```python
ACCESS = {"owner", "organization_admin", "organization_capability", "unspecified"}

def summarize(a):
    assert a["access_via"] in ACCESS
    if a["type"] == "claude_security_scan_project_asset_updated":
        return a["updated_fields"][0]
    if a["type"] == "claude_security_scan_project_ownership_transferred":
        return a["previous_owner_id"], a["new_owner_id"]
```

**One value set for two activity types.** Those four strings are the values of `access_via` on the ownership transfer, which has neither "member" nor "organization_share". The activity for changed repository scan settings allows six values: those four plus "member" and "organization_share". The assertion rejects valid settings changes.

**Indexing `access_via`.** The field is optional and nullable on both types. On a transfer it is absent when no project relationship was involved.

**Taking the first updated field.** `updated_fields` is optional, it can be empty, and it can list more than one setting, such as "branch", "base_paths" (scanned directories) or "exclude_paths" (directories left out).

**Assuming a previous owner.** `previous_owner_id` identifies whoever owned the scan project before the transfer, and it is absent when the project had no owner.

The revised version:

```python
TRANSFER_ACCESS = {"owner", "organization_admin",
                   "organization_capability", "unspecified"}
ASSET_ACCESS = TRANSFER_ACCESS | {"member", "organization_share"}

def summarize(a):
    via = a.get("access_via")
    if a.get("type") == "claude_security_scan_project_asset_updated":
        assert via is None or via in ASSET_ACCESS
        return a.get("updated_fields") or []
    if a.get("type") == "claude_security_scan_project_ownership_transferred":
        assert via is None or via in TRANSFER_ACCESS
        return a.get("previous_owner_id"), a["new_owner_id"]
```

For display labels on transfers, "owner" means the owner before the transfer, "organization_admin" means an administrator of the organization's security scanning, and "organization_capability" means an all-projects capability such as "Manage all projects".